### Running `/big-bets` when self-hosted environments are allowed

In an organization with **Allow self-hosted environments** switched on, Claude Code will not go through with a `/big-bets` run that has to upload your repository. (`/big-bets` is the command that searches for and ranks high-value jobs using a cloud session.) Two steps remove the need for an upload: put the repository on github.com by pushing it there, and add the Claude GitHub App to that repository. If the run still depends on uploading while the setting is on, it stops and reports `Your organization doesn’t allow this upload`.